`$message->content` holds the content blocks of a reply from `$client->messages->create(...)` in the Anthropic PHP SDK. To print Claude's text, search those blocks with `array_find` for one that is an instance of `\Anthropic\Messages\TextBlock`, then read its `text` property. The null-safe operator `?->` handles the case where the search finds no text block.

```php
use Anthropic\Messages\Model;

$client = new Client();

$message = $client->messages->create(
    maxTokens: 1024,
    messages: [['role' => 'user', 'content' => 'Hello, Claude']],
    model: Model::CLAUDE_OPUS_5_6,
);

$textBlock = array_find($message->content, static fn ($block): bool => $block instanceof \Anthropic\Messages\TextBlock);
echo $textBlock?->text;
```